**Worked example: from reported sales to a budget proposal**

Suppose an advertiser runs both Sponsored Products and Sponsored Brands campaigns on Amazon and has an approved total budget to divide between them. Both ad products fall within the range of Amazon Ads Optimizer – Automations.app, a Claude marketplace plugin whose listing advertises 12 Amazon Ads skills. Besides those two ad products, the listing names display, keyword and ASIN (product identifier) targeting, bids, budgets, ACoS, ROAS and reporting. The order of steps below is one illustration of how three of the skills could be combined.

**Step 1: reconcile the figures.** The advertiser notices that reported sales for the two ad products are hard to square with the overall total. `amazon-ads-attribution-qa` is described as handling this kind of problem. It reconciles the sales and purchases that Amazon Ads reports, working across ad products, totals and attribution definitions.

**Step 2: measure efficiency.** Next the advertiser wants to know ACoS (advertising cost of sales) and ROAS (return on ad spend). `amazon-ads-acos-roas` calculates those measures and explains them, and it does the same for contribution-based targets. The basis it uses is mature attributed sales.

**Step 3: revisit the allocation.** Finally, the advertiser asks whether the budget is divided well among campaigns. `amazon-ads-budget-pacing` diagnoses how the Amazon Ads campaigns are pacing and proposes changes to the allocation. Those proposed changes remain within the approved total, so a proposal redistributes the budget without exceeding the amount the advertiser approved.